The Anthropic Terraform provider manages Claude Tag only for a Claude Enterprise organization, because the beta Claude Tag API is limited to that type. Its provider block takes the organization's ID:

```hcl
organization_id = "<your Claude Enterprise organization ID>"
```

The provider also needs an Enterprise Admin API key for the same organization. If the key belongs to another organization, the organization pin stops the provider. The `experimental-claude-tag-2026-10-21` beta header is sent for you.